`"goal"` in `_state.json` preserves the objective of an eval hill-climb, the loop that edits a Claude-powered app and re-runs a fixed eval. Without this record in the state file, a resumed session can silently fall back to climbing the score. The fragment below describes a loop that drives `cost_usd` down while holding `accuracy`:

```json
"approve_each_round": false,
"goal": {"target": "cost_usd", "direction": "lower", "hold": ["accuracy"]}
```